**I'm writing error handling for workspace creation. Are all the endpoint-specific errors 400s, or do I need to handle other statuses?**

Most are 400s, but four are not. The Claude API's beta Create Workspace endpoint (`POST /v1/organizations/workspaces`) uses these other statuses:

- `sandbox_egress_restricted` comes with HTTP 403.
- `external_key_changed` comes with HTTP 409.
- `authorization_check_unavailable` comes with HTTP 503.
- `workspace_created_incomplete` also comes with HTTP 503.

Every other endpoint-specific code, such as `approval_required` or `storage_verification_failed`, arrives with HTTP 400. Two codes share 503 and many share 400, so read `error.details.error_code` in the response body to distinguish them. The endpoint can return the Claude API's general HTTP errors as well.